A driving school's software grew in layers: a PHP booking site, a TypeScript student portal, a Ruby admin panel and Python reporting scripts. All four call Claude, and the lone developer must switch on the same two experimental features everywhere without mixing up syntax.

Each Claude SDK has a namespace for beta calls and a `betas` parameter that it converts into the `anthropic-beta` header.

| SDK | Namespace | Listing betas |
| --- | --- | --- |
| PHP | `$client->beta` | `betas: ['feature1', 'feature2']` |
| TypeScript | `client.beta` | `betas: ["feature1", "feature2"]` |
| Ruby | `client.beta` | `betas: ["feature1", "feature2"]` |
| Python | `client.beta` | `betas=["feature1", "feature2"]` |

PHP is the only one of the four with arrow syntax, and Python is the only one that uses an equals sign. TypeScript and Ruby look alike. `feature1` and `feature2` are placeholders for exact documented names, and the features behind them remain experimental.